Read-only Git access for agents in self-hosted Claude Managed Agents comes from listing the host and stopping there:

```yaml
git:
  allowed_hostnames:
    - github.com
```

With no `allowed_push_refs` key, agents have read access only. When you later want pushes confined to one family of branches, add `refs/heads/agent/` to `git.allowed_push_refs`. Because that entry ends in a slash, it matches all branches under it, such as `agent/fix-tests`, and it leaves `main` out. Any branch it matches can be force pushed by an agent unless the Git host prevents it.